On a Windows SSH host, a junction or folder link that sits in a permitted folder but points somewhere unlisted is refused by Claude Desktop sessions and by Claude's file tools. Third-party (3P) deployments got this behavior with v5.11492.0, released on 2026-11-12. The fix is to add the link's destination folder to `allowedWorkspaceFolders`, the setting that the release changed.